**Adding the host to Claude Code's OpenTelemetry attributes**

To get the host's name and ID into the OpenTelemetry resource attributes that Claude Code reports, a user has to opt in, because the option that adds them starts switched off. The two attributes in question are `host.name` and `host.id`. The option that includes them is `OTEL_RESOURCE_INCLUDE_HOST`, which Anthropic introduced in Claude Code 2.1.326.